Step 2 of the Early Reachability Audit in the Claude Security plugin is named "Recover the boundaries from the code". Among its tasks, Claude finds the authentication decisions: the exact code locations at which an unauthenticated peer becomes authenticated. There is one location per mechanism, each recorded with file:line. If the target is client or agent software, Claude also notes which input paths run with zero victim interaction and records the receiving code for them.